# Naming an app versus proving it: identity at `auth.claude.com`

Anthropic's authorization server, `auth.claude.com`, needs to learn two things about a request from a Linked billing app: which app the request is for, and whether it really comes from that app. Linked billing is the beta feature through which customers pay for a product's Claude usage from their own Claude organization, and each question has its own mechanism.

The client ID answers the first. Registering a product as an OAuth app in the Claude Console produces an identifier beginning with `clid_`, displayed at the top of the app's page. The registration binds it to a redirect URI, the address in the product where the customer's browser arrives after approving, subject to the redirect URI rules. All requests to the authorization server include the client ID, the redirect to the approval page among them. The value is public.

The client assertion answers the second. The developer's identity provider issues this short-lived JWT to the back end, which sends it as proof of origin. It needs protection, because anyone who intercepts one can use it until it expires.

How much that proof is worth depends on the match settings on the app's **Client authentication** tab. A developer either sets a **Subject pattern** for the token's `sub` claim or defines claim conditions under **Advanced match options**. The server accepts every token from the chosen identity provider that satisfies these settings. If one provider signs tokens for many workloads and the pattern matches several of them, tokens from all of those workloads are accepted. The settings should therefore be as narrow as the back end permits.